**Our chat workers get redeployed several times a day. How much message thread bookkeeping can the Anthropic SDK take over, and what stays on us?**

The SDK thread helper (`client.beta.messages.thread(...)` in Python and TypeScript) is preferred over setting the `thread` field yourself. For the message threads beta on the Messages API, it adds the beta header, creates the thread on the first turn, leaves `system` and `tools` out of continue requests, and replays the full conversation once on `thread_not_found`, `thread_already_continued` or `thread_continue_in_flight`.

Durability stays with you. The helper holds its copy of the conversation in memory only, so a redeploy that ends the process takes that copy with it. Any conversation that must survive needs to be saved by your application.